**The setting that switches it on**

A developer at a museum has an agent that works through catalogue records, and she wants it to be able to spread a job of hundreds of records across many agents. She has read that this is possible and needs the exact configuration.

The feature is dynamic workflows in Claude Managed Agents, in beta on the Claude Platform since October 9, 2026, under the `managed-agents-2026-04-01` header. In a dynamic workflow, the agent writes a program that sends many agents out in phases and merges what they return. She turns it on by setting the agent's `multiagent` field to this value:

```json
{"type": "multiagent_20261001", "workflows": {"type": "enabled"}}
```

The outer `type` is `multiagent_20261001`, and the nested `workflows` object has the type `enabled`. After setting the field, she uses the system prompt to tell the agent when to start a run.